At 11 a.m. a café's ordering kiosk replaces the breakfast menu in Claude's instructions with the lunch menu. A customer who began chatting at 10:58 finds the next turn refused.

The kiosk uses the Claude SDK's helper for message threads (beta), which let the Messages API hold a conversation briefly so that later requests send only new messages. Once a thread has a response, the helper refuses any turn that changes `system` or `tools`.

To move this customer to lunch, the code can `fork` the helper and call `update` on the fork before the fork's first turn. It can also start a new thread from the helper's `params`. Either way, the whole conversation goes out in a new create request.

On models such as Claude Haiku 5.5, the changed prompt invalidates earlier `thinking` and `redacted_thinking` blocks and can cause a 400. A fork keeps them; starting from `params` allows removing them.